**Q: Should I back off and retry on `credential_limit_exceeded`? It sounds like a rate limit.**

It's about how many credentials the Bundle holds, not how fast you send requests. The Claude Tag API (beta, available only to Claude Enterprise organizations) returns this code with status `400` when the Bundle is at its credential limit, along with this message:

```text
the bundle holds as many credentials as it can
```

There are two fixes. Delete one of the Bundle's credentials to free a slot and then send your request again, or add the new credential to a different Bundle. Deleting a credential can't be undone, so read it first and make sure it's no longer needed.